`status: "failed"` on a `tool_result` block means that the tool call has ended with an error. In async tools on the Claude Messages API, where slow calls report results later, it has the same meaning as `is_error: true`. Pick one of the two fields, because a block can't have both `status` and `is_error`. The `content` of a failed result must be text and can't be empty.